**Let Claude Science run code on this computer** is the switch in the Claude desktop app that allows Claude Science code to run on your own machine instead of Anthropic's cloud. Open **Science** in the sidebar and turn it on under **Your computer**. If the sidebar doesn't show **Science**, look in **Settings > Capabilities**. On Linux, the switch runs code directly in a sandbox, where files are less protected than in a virtual machine. That needs version 19.28495 or later, Linux kernel 5.14 or later, and on Team and Enterprise plans an Owner's permission.